A chemist moving into a biology lab finds his new colleagues' projects bewilderingly varied. He wonders whether some common shape lies underneath them that would help him think up work of his own.

The "Intuition Pumps for Scientific Problem Ideation" reference, part of the scientific-problem-selection skill in Anthropic's Bio-Research plugin, starts from such a shape. Its framework holds that most biological and chemical science projects involve three activities: "perturbing a system, measuring it, and analyzing the data." The claim covers most projects, not all of them. The skill's structured ideation rests on this view, including its intuition pumps, which are systematic prompts for generating research ideas. The chemist can read each labmate's project by asking what it changes, what it observes, and how it analyzes the results, and then ask the same three questions of his own ideas.